To find the triage of a demand letter processed with the claude-for-legal litigation-legal plugin, look in the folder `~/.claude/plugins/config/claude-for-legal/litigation-legal/inbound/[slug]/`. The written analysis is saved there as `triage.md`. The letter that prompted it is in the same place, either copied or linked, under the name `incoming.[ext]`. This layout comes from the instructions that Anthropic's `/demand-received` skill gives Claude for triaging an inbound demand.